# Claude Managed Agents: Definition and Purpose

Claude Managed Agents is a suite of composable APIs from Anthropic for building and deploying cloud-hosted agents at scale. Anthropic announced it on April 8, 2026, and released it that day in public beta on the Claude Platform. Its intended range runs from single-task runners to complex multi-agent pipelines.

## Two parts

The product joins two things. The first is an agent harness that Anthropic manages, the orchestration layer that decides when to call tools, how to manage context and how to recover from errors. The second is production infrastructure, which covers state, memory, permissions and scheduled execution.

## The problem it addresses

Anthropic's argument for the product starts from the work that precedes a launch. By its account, shipping a production agent required sandboxed code execution, checkpointing, credential management, scoped permissions and end-to-end tracing, which amounted to months of infrastructure work before users saw anything. Teams also had to rework their agent loops for every model upgrade. Anthropic claimed that Managed Agents takes a team from prototype to launch in days rather than months, and it summarized the claim as getting to production 10x faster.

## Who does what

Responsibility is split between the developer and Anthropic. The developer defines three things about the agent: its tasks, its tools and its guardrails. Anthropic then runs the agent on its own infrastructure. The decisions made during a run about tool calls, context management and error recovery belong to the built-in orchestration harness.